Does caching a Claude prompt prefix still work when requests go through a cloud provider's platform? For the Messages API it does, with status Available (not beta) and with every model included. A developer sending the same long system prompt again and again can opt in to prompt caching with `cache_control` on any of four such platforms: Microsoft Foundry, Amazon Bedrock, the Amazon Bedrock (bedrock-runtime) variant, and Claude Models on Google Cloud (Google managed).